Next season's lookbooks at a fashion brand are tagged "Embargoed," with child tags for Spring and Autumn. A developer is writing the block list that keeps them out of Claude uploads and wonders whether the parent tag's ID is enough.

It isn't. Inference hooks file checks (beta, for Claude Enterprise) send the brand's AI security server a file frame per covered upload. When `sensitivity_labels.type` is `found`, `labels` lists up to 16 Microsoft Purview labels, and the rule compares each `label_id` with the GUIDs it blocks, denying on a match. A file names only the label actually applied, so a lookbook tagged with the Spring sublabel carries only that GUID. Every sublabel belongs in the list:

```python
def is_blocked(labels, blocked_guids):  # blocked_guids includes sublabels
    return any(label["label_id"] in blocked_guids for label in labels)
```

No match doesn't prove the file is unlabeled, since `labels` can be empty or incomplete.